**Embedding image bytes in a Messages API request**

To carry an image inside the request to Claude, turn its bytes into text first. In Python, pass the bytes to `base64.standard_b64encode` and call `.decode("utf-8")` on the result. Put that string in `data`, state the format in `media_type`, and set the source `type` to `base64`, which is the Messages API's name for this method. Here `image_url` is the address of a JPEG:

```python
import base64
import httpx2

image_data = base64.standard_b64encode(httpx2.get(image_url).content).decode("utf-8")
block = {
    "type": "image",
    "source": {
        "type": "base64",
        "media_type": "image/jpeg",
        "data": image_data,
    },
}
```